A skill's `url`, in the `skills` array that a bootstrap endpoint returns to the Claude for Office add-in, is a presigned URL from S3, GCS or Azure SAS. The add-in fetches it with a bare GET and adds no auth headers, so auth must be baked into the signature. The response body is sniffed as a zip or as `SKILL.md` text, just as with the inline base64 field `content`. It suits zips with images or cases where base64 bloats the response, while `content` is simplest for small text-only skills.

```json
"url": "https://yourbucket.s3.amazonaws.com/skills/deal-memo.zip?X-Amz-..."
```